Anthropic's guide on Zero Trust for AI agents offers a rule for uncertain cases when choosing between security controls: "When in doubt, prefer a control that removes a capability over a control that throttles it." The advice accompanies the guide's "impossible, not tedious" design test, which asks whether a control makes an attack impossible or just tedious.